A TypeScript developer wants Claude to renew library loans on a university website. He has started hand-writing a cycle that sends a request, reads the action Claude asks for, runs it in a browser, and sends the result back. The plumbing is taking longer than the product.

The SDK toolsets cover that plumbing. Anthropic's Python and TypeScript SDKs include a browser toolset class, in beta, for the browser use tool (`browser_toolset_20260801`). The developer supplies a driver that operates the browser, and he has two ways to get one: begin from a partner's driver, or write his own in Python or TypeScript. The SDK then runs the loop, along with whichever checks he configures. Handling the tool calls directly through the Messages API remains possible, but the SDK toolsets are the recommended starting point for a project like his.